Ski-resort staff use an operations assistant built on `claude-sonnet-5-6`. One tool posts a single announcement to guests, and another reads snow depth from many stations. The developer would like the first used in the ordinary way and the second used from a script that loops over stations.

On the Claude API, each tool definition can carry `allowed_callers`, the field behind programmatic tool calling, where Claude calls tools from code in a code execution container. It has three possible values:

- `["direct"]` guides Claude to call the tool directly. Omitting the field gives this default.
- `["code_execution_20260120"]` guides Claude to call the tool only from within code execution.
- `["direct", "code_execution_20260120"]` allows either route.

The announcement tool needs no change. The snow-depth tool gets `["code_execution_20260120"]`, and the request must include the code execution tool at version `code_execution_20260120` or later. These values are guidance, not a hard block on direct calls.